Helen leads IT at a museum on a Claude Team plan, where she is the Primary Owner. She wants an inventory of the artifacts staff have built in Claude, and she has been emailing curators one by one to ask what they made and who can see it.

The Claude organization data export gives her a list of artifacts with a link to each one. The list can also include details such as title, description, type, dates, view counts, and how many people each artifact is shared with. It has gaps: deleted artifacts are not listed, and neither are legacy artifacts, meaning those made in a chat before September 16, 2026. For a legacy artifact, Helen can look in the conversation, because its text is usually in its chat.